**Q: What do n8n's own engineers say about working with Claude?**

Two of them are quoted in the Claude customer case study on n8n's AI Workflow Builder, the company's chat-based workflow creator. JP van Oosten, Engineering Manager of n8n's AI team, said: "Tool calling is top-notch in Claude, as well as its coding capabilities." He called both "essential to our approach in the AI Workflow Builder." Oleg Ivaniv, Lead Engineer on the product, said, "Latency and quality were really good." Neither quote names a model version, but at the time of the case study n8n's prompts were heavily tailored to Claude Sonnet 4.5.